**Unexpected objects in the notebook**

Felix, a data analyst, asked Claude in a notebook for a one-sentence product blurb and wanted to watch it arrive gradually. The first lines of output were object printouts with no blurb in sight, and he assumed that something had broken. His Claude Python SDK code, where `client`, `model` and `messages` are his client, model name and conversation, was:

```python
stream = client.messages.create(
    model=model,
    max_tokens=1000,
    messages=messages,
    stream=True
)

for event in stream:
    print(event)
```

The output is correct. Iterating over a `client.messages.create(..., stream=True)` result yields raw event objects, starting with a `RawMessageStartEvent` and then a `RawContentBlockStartEvent`. The first announces that a new message is being sent, and the second announces a new content block. The text follows in ContentBlockDelta events. For words alone, Felix can use `client.messages.stream` with `stream.text_stream`.